The Claude Plugins API is available to Claude Enterprise organizations only. That restriction covers List Plugin Versions (`GET /v1/organizations/plugins/{plugin_id}/versions`), the endpoint that returns a Plugin's versions newest first. Two kinds of organization are excluded: Claude Platform organizations, also called Claude Console organizations, and organizations that have HIPAA readiness enabled.